Lena on the help desk at a regional hospital group gets a ticket: the administrator uploaded an updated setup for the spreadsheet assistant, the portal accepted it, and users see exactly what they saw before.

Anthropic's `claude-for-msft-365-install` plugin lists this symptom for the Claude Office add-in manifest as "Re-upload accepted but nothing changes". Microsoft 365 caches the manifest by ID and version, so an upload that repeats both is not treated as new.

Lena tells the administrator to edit `<Version>` in `manifest.xml` and give it a higher fourth segment. If the deployed version was `1.0.0.9`, it becomes `1.0.0.10`. The edited file should then be re-validated:

```bash
npx --yes office-addin-manifest validate manifest.xml
```